A chase draft, the reminder to a past-due supplier in the Claude for Manufacturing supplier-quote-request skill, says nothing about other bids, not even that any exist. It holds no other supplier's name, no price, no count of bids received, no "you are the last to respond", no "we will decide with the bids we have" and no "this is competitive". The deadline and the package are its only pressure, and the outbound check runs on every chase block. A buyer asking to reveal where a competitor landed gets the draft without it, plus one sentence why.